Two part-time developers maintain the assistant for a campsite-booking network, and they want to know which installation leaves fewer recurring chores. They plan to let Claude reach their availability server through MCP tunnels on Claude Platform (research preview), installed on Kubernetes with the Anthropic Helm chart.

The chart has two provisioning modes, and credential upkeep separates them. With programmatic access, the recommended mode, the chart's setup component authenticates through Workload Identity Federation, which requires a federation rule scoped to `workspace:manage_tunnels`. Tunnel token rotation then happens atomically through `helm upgrade`, and a CronJob renews the server certificate, although the team still monitors expiry.

Without programmatic access (`setup.enabled: false`), there is no federation to configure, but every credential task is manual: rotating the token in the Claude Console, signing new certificates with `openssl`, and updating the Kubernetes Secrets. Programmatic access suits a team this short on time.